**`limit` before and after a Claude Enterprise analytics migration**

`limit` counts time buckets on the legacy Claude Enterprise `usage_report` and `cost_report` endpoints, and it counts rows in the beta Usage and Cost Analytics API. The difference follows from the response shape. Legacy responses are buckets, oldest first, empty ones included, each capped at its top 100 groups. The newer API returns one row for every combination that has data, ranked by `order_by`. A row carries its own `starting_at` and `ending_at`, holds dimensions in `group`, and holds metrics in `usage` or `cost`.